**We're watching every dollar on software. How much are the partner deals in Anthropic's startup program actually worth?**

Anthropic puts the figure at up to $45,000. Members of Claude Startups, its program for early-stage founders building on Claude, can access discounts and credits worth up to that amount from companies building with Claude. Note the wording: $45,000 is a ceiling, and the value is made up of discounts and credits. Anthropic presents the benefit under the heading "Tools to run an AI-native company." It is a benefit for members, and the program page says the current cohort is full and new applications are not being accepted right now.